The Control Plane plugin on the Claude marketplace lists tools for creating, deploying, and deleting resources, among them `build_image`, `deploy_app`, `deploy_sandbox`, `create_workload`, `create_gvc`, `create_domain`, `add_database`, `create_app_files_upload_link`, and `delete_resource`. Its tools for access and security include `create_identity`, `create_policy`, `create_secret`, and `allow_workload_access`. All thirteen names appear in the tool list on the plugin's page.